**Question:** We manage a mix of Linux, Mac and Windows machines running Claude Desktop on third-party (3P). How do I write the setting that lets Code sessions run over SSH on our dev domain?

**Answer:** The key is `sshHostAllowlist`, and its form depends on how you deliver configuration. In Claude Desktop's Linux configuration file, `/etc/claude-desktop/managed-settings.json`, add it alongside your other settings. This example turns on SSH remote sessions for one domain:

```json
{
  "sshHostAllowlist": ["*.dev.example.com"]
}
```

In a `.mobileconfig` or a registry policy, write the array as a JSON string. In a bootstrap response, place the key inside the `codeSurface` object. List only hosts you trust, since enabling the feature sends your inference credential to them unless it is one that stays on the device. Devices need Claude Desktop 1.40609.0 or later.